`"decision": "block"` is output that a Claude Code hook can print to block a call. Version 2.1.326 changed it to hold in more cases than before. The change comes with a warning: a hook that always prints

```
"decision": "block"
```

may start blocking calls under 2.1.326.